**Q: Half our bug reports start as long Slack threads. Can we just hand one of those to Claude Code, and how would that work?**

You can. Tag @Claude in the Slack thread that holds the bug report or feature request. Claude reads the whole thread and then works through the task in stages. It posts the resulting pull request back in the same thread. Everything stays in the channel history, so the rest of your team can see it there.